The Anthropic SDK for Python is mostly generated code, according to CONTRIBUTING.md in the anthropic-sdk-python repository. Modifications made by hand are persisted between generations, but they may result in merge conflicts between the manual patches and the changes that come from the generator. Two directories are exempt from this: the generator never modifies the contents of `src/anthropic/lib/` or `examples/`.